**I run the service, but a colleague created its 30-day Claude API key. Which of us hears about it before it lapses?**

Your colleague does. Anthropic emails the creator of a Developer API key before it expires, and that email is sent if the key lasts at least 3 days, which a 30-day key does. You have two ways to track the date yourself. The API keys table in the Claude Console shows each key's expiration, and the Admin API reports an `expires_at` field for each key on List API Keys and Retrieve API Key. Use either one to rotate ahead of time, because requests made with an expired key return a 401 `authentication_error` and the key can't be turned back on.